`cold-start-interview`, a skill in the privacy-legal plugin of Anthropic's claude-for-legal repository, lists several occasions for its use. It applies on the first run, and when the plugin's practice profile, CLAUDE.md, is missing or still has placeholders. It also applies when the user says "set up the privacy plugin", "onboard me" or "configure privacy", and when the user wants to re-run the interview or re-check integrations.